To take a user out of a workspace through the Claude API, send a `DELETE` request whose URL names the workspace first and the user second, in the form `/v1/organizations/workspaces/{workspace_id}/members/{user_id}`. What gets deleted is that user's membership in that one workspace. In the Claude API reference, the operation carries the name Delete Workspace Member.